Assigning a host or co-host in a Zoom Video SDK session happens when the join token is generated, before the user enters. A developer might reach for `makeHost()` or `makeManager()` at runtime, but the Zoom plugin for Claude (anthropics/knowledge-work-plugins) says those API calls are unnecessary. Its Video SDK authorization reference places the whole decision in one JSON Web Token claim, `role_type`.